Model-training runs launched from a machine-learning assistant sometimes stall for an hour. The developer wants Claude to hear back at least every fifteen minutes, so that the researcher gets an update.

The setting for this is `max_wait_seconds` on the wait tool, the tool that Claude calls under async tools on the Messages API (Claude Opus 4.8 and newer) when it has nothing to do until a result arrives:

```json
{ "type": "wait_20261101", "name": "wait", "max_wait_seconds": 900 }
```

The optional value limits a single wait and is an integer number of seconds from `1` to `86400`. The API passes it on to Claude but doesn't enforce it. No request is open during a wait, and the API measures no timeout. The application therefore runs its own timer and answers the `wait` call within 900 seconds, even if training hasn't finished.